# Briefing: memory store attachments on Anthropic deployments in Terraform

**Subject.** The `anthropic_beta_deployments` data source belongs to the Anthropic Terraform provider, public beta software for managing an Anthropic organization and Claude Managed Agents resources as code. This briefing covers how the data source reports a memory store attached to a deployment's sessions.

**Where it sits.** Every deployment in `items` has a read-only `resources` list. An entry in that list is a `file`, a `github_repository` or a `memory_store`; those are the three nested attribute types. The `memory_store` type, at `items.resources.memory_store`, has three string attributes: `memory_store_id`, `access` and `instructions`.

**Identity.** `memory_store_id` holds the ID of the store, which looks like `memstore_...`. An ownership condition applies: the store has to belong to the caller's organization and workspace.

**Access mode.** `access` is either `read_write` or `read_only`. The default is `read_write`. With `read_only`, the store is mounted as a read-only filesystem.

**Guidance for the agent.** `instructions` tells the agent how to use this store. The guidance is per attachment, meaning that it is recorded on the resource entry that attaches the store. The text is rendered into the memory section of the system prompt, and its length is capped at 4096 characters.

**Reading an entry.** The three attributes together say which store is mounted, in which mode, and what the agent is told about using it.